A documentation platform lets Claude revise Markdown files for its writers. Some customers are still routed to an older model, while new accounts use Claude 4. The developer hard-coded one file-editing tool definition for everyone and wonders whether that is right.

The text editor tool on the Claude API is model-keyed, which means the correct version follows from the model being targeted. `text_editor_20250728` is for Claude 4 and later models. `text_editor_20250124` is for models earlier than Claude 4.

She should therefore pick the `type` string at the point where she picks the model: requests to Claude 4 or later list `text_editor_20250728` in `tools`, and requests to earlier models list `text_editor_20250124`. Neither version needs a beta header. Text editor is a client tool, so Anthropic defines its schema and her application performs the edits.